**When a custom tool may run in a Claude Managed Agents session**

Receiving a request for a custom tool does not by itself mean your Ruby code should execute it. Some calls need to be confirmed beforehand, and denied calls must be left alone entirely, with no execution and no reply. To tell these cases apart in the Ruby SDK's beta sessions API, read the `agent.custom_tool_use` event's `evaluated_permission` first: `ask` marks the confirm-before-running case, while `deny` marks the never-run, never-answer case.